Even a token count can fail after code from Claude Sonnet 5 or Claude Opus 4.1, 4.5, 4.6, 4.7, 4.8, or 5 is pointed at Claude Opus 5.6, if the request obliges the model to call a tool. Both message requests and the token counting endpoint return a 400 error reading `tool_choice: type "tool" and "any" are not supported for this model.` The field is spelled `toolChoice` in the Java and PHP SDKs and `ToolChoice` in C# and Go. The unsupported feature is forced tool use.